A podcast producer's show-notes script calls Claude from Python. He read about a new capability, upgraded the library to its latest release, and reran the script, but the capability is nowhere to be found. He begins drafting a bug report.

The likelier cause is on his own machine. When the Anthropic Python SDK (the `anthropic` package) has been upgraded to the latest version and expected new features don't appear, the Python environment is probably still using an older version of the package.

He can check before filing anything by adding this to the show-notes script itself, so that it runs in the same environment as the Claude API calls:

```python
import anthropic

print(anthropic.__version__)
```

The output is the SDK version in use at runtime. If it is older than the release he installed, the environment running the script still needs the upgrade.